The project and project document delete endpoints in the Claude Compliance API each have a 404 message of their own, different from the wording that the read endpoints use for a missing resource:

```text
DELETE /v1/compliance/apps/projects/{project_id}
No project found with provided id, or it has already been deleted.

DELETE /v1/compliance/apps/projects/documents/{document_id}
No project document found with the provided id, or it has already been deleted.
```

Both responses carry the error type `not_found_error`.